**`sandbox.credentials.files`**

This Claude Code setting protects credential files or directories from sandboxed commands. Its value is an array of objects, each holding a `path` and a `mode` of `"deny"` or `"mask"`, plus optional mask fields. It is unset by default. The key is allowed in user, project, local and managed settings files, but Claude Code drops `mask` entries found in project `.claude/settings.json` or local `.claude/settings.local.json`.

```json
{
  "sandbox": {
    "credentials": {
      "files": [{ "path": "~/.pgpass", "mode": "deny" }]
    }
  }
}
```